**The `block` policy and embedded frames**

The `block` value of `builtinBrowserDefaultDomainPolicy` limits Claude to listed sites in the built-in browser of Claude Desktop on third-party (3P), and it applies to frames as well. A frame loads only from a site that the policy allows. Allowing the main site is therefore not enough when that site embeds a page from somewhere else, such as a video player or a sign-in form. Admins should add those embedded sites to `builtinBrowserAllowedDomains` along with the sites that embed them.